**The macOS reference map's documentation anchors (Zoom plugin, video-sdk skill)**

The macOS reference map is a file in the video-sdk skill of the partner-built Zoom plugin, kept in the GitHub repository anthropics/knowledge-work-plugins at `partner-built/zoom-plugin/skills/video-sdk/macos/references/macos-reference-map.md`. Under the heading "Docs anchors" it lists two links for the Zoom Video SDK on macOS. The first is the integration docs at https://developers.zoom.us/docs/video-sdk/macos/. The second is the API class index at https://marketplacefront.zoom.us/sdk/custom/macos/annotated.html.